Claude setup for HR work has three parts and takes a few minutes. Connectors come first, giving Claude access to apps the team already uses, such as Google Drive or Microsoft 365. Next is a project, which holds the handbook, templates, and instructions that get reused. The third part is a set of HR skills, each a saved set of instructions for one task, added through the Human Resources plugin. Afterward, chats started in the HR project begin from the team's handbook and templates.